**Avoiding duplicate large folders across Claude Code worktrees**

Folders like `node_modules` and `.cache` need not exist as separate copies in every git worktree. Claude Code can link them from the main repository into the worktrees made by background sessions, isolated subagents, `EnterWorktree`, and `--worktree`, though by default it links nothing. To turn this on, list the folders, written relative to the repository root, under `worktree.symlinkDirectories` in settings.json:

```json
{
  "worktree": {
    "symlinkDirectories": ["node_modules", ".cache"]
  }
}
```